**What information do I get about each RBAC Group?**

*We want to build an internal table of our Claude Enterprise groups. Which columns can I expect from the list call?*

The example 200 response for List RBAC Groups (`GET /v1/organizations/rbac_groups`, beta, Claude Enterprise organizations only) shows seven fields on a group in the `data` array:

```json
{
  "id": "rbac_group_012rppKaSVsmTo6NqRDXQXNF",
  "created_at": "2024-10-30T23:58:27.427722Z",
  "name": "Engineering",
  "role_ids": [
    "rbac_role_016J8xVtKpDq3Wy9ZmN2hR4s"
  ],
  "source_type": "direct",
  "type": "rbac_group",
  "updated_at": "2024-10-30T23:58:27.427722Z"
}
```

That gives you an `id`, a `name`, an array of `role_ids`, a `source_type` (`"direct"` in this sample), a `type` of `"rbac_group"`, and the two timestamps `created_at` and `updated_at`. The values above are sample data from the Claude API reference.